**Finding out why server-managed settings did not load in Claude Code**

When a Claude Code session lacks its server-managed settings, either the load failed or the settings weren't fetched, which happens on Bedrock, Vertex or a third-party provider, or with a custom `ANTHROPIC_BASE_URL`. From version 2.1.248, running `/status` or `/doctor` shows a line that explains the case, and a failed load also produces a startup warning. Claude Code's changelog calls these additions server-managed settings diagnostics.